**Annotated Transcript: One Debugging Session, Turn by Turn**

The notes below follow a developer's session with a coding assistant built on the Claude API and Claude Fable 5.1. That model has preserved thinking, so a replayed `thinking` block stays valid only while the system prompt, tool set and messages before it match what its `signature` recorded. Tier 0 marks a non-edit, and Tier 4 marks a practice to stop.

*Turn 3.* A request times out and the client retries it. The compared prefix is unchanged, so this is Tier 0.

*Turn 5.* The developer edits the latest message, resubmits it, then branches from a restored checkpoint. All of these are Tier 0, as regenerate and rewind would be.

*Turn 6.* The harness moves a `cache_control` marker and sorts `tools` alphabetically. Neither counts as an edit.

*Turn 8.* The session switches to Claude Fable 5.2. A switch is not a prefix edit. Whether the new model can read the older blocks is decided by a separate model check.

*Turn 10.* The shell tool should no longer be offered. The harness uses `tool_removal` and leaves the entry in `tools`, so earlier reasoning holds. A tool that becomes available later would arrive through `tool_addition`.

*Turn 12.* The developer notices an access token pasted at turn 2. It gets removed, even though removing earlier content is otherwise discouraged. Secrets, personal data and injected text are the exception to that rule.

*Turn 14.* Someone proposes pruning old tool results to cut spend. Snipping for cost is Tier 4 prefix surgery with no workaround, so the proposal is rejected.

*Turn 15.* After a 400, a wrapper strips content and retries without recording it. An unrecorded strip-and-retry is Tier 4, as is a missing predecessor, and the wrapper is disabled.